An IT lead at an architecture firm is building a dashboard of staff activity in Cowork and needs to know which columns she can expect in each record. Cowork's OpenTelemetry monitoring, available on Team and Enterprise plans, exports events to the firm's collector. Sessions on a user's computer need Claude desktop app 1.1.4173 or later.

The events share a set of standard attributes: `session.id` (a unique session identifier), `organization.id` (the organization UUID), `user.account_uuid` (the user's account UUID), `user.account_id`, `user.id`, `user.email`, `workspace.host_paths` and `terminal.type`.

She should check her deployment type before fixing the schema. The four account attributes, `organization.id`, `user.account_uuid`, `user.account_id` and `user.email`, appear on first-party deployments only and are absent on third-party ones. In cloud sessions, `user.email` can also be missing and `user.id` can change.